**Beginner question: the call to `claude-sonnet-5-6` succeeded, but there's an entry saying `thinking_dropped` and `prefix_binding_mismatch`. What happened?**

One of the thinking blocks in your history failed the prefix check. On Claude models with preserved thinking, such as `claude-sonnet-5-6`, a thinking block records what came before it. When the content ahead of the block no longer matches that record, the block is invalid. The `thinking_dropped` type tells you the API removed it from the request, so that reasoning was lost even though no error came back.

This combination is yours to fix: find what your code changed before the block that the entry's `path` names, such as `system`, `tools` or an earlier message. These entries appear in the `input_transformations` array, which needs the `thinking-binding-controls-2026-08-01` beta header.